Midway through an eval pass, a change to a Claude app can look like a gain and then turn out to be a loss once the remaining cases complete, or the reverse. For that reason the `/claude-api hillclimb` loop waits for all cases to land before stating how a round scored. If a number is unavoidable earlier, it goes out marked as incomplete with a case count in the form `N/total`.